Mei, an infrastructure engineer, has been asked to produce a record of every request that Claude Code sends, showing which employee made it. Her first attempt was matching network timestamps against login records by hand.

For request-level audit logging, Anthropic recommends placing a gateway between developers and the API provider. The same recommendation applies when traffic has to be routed according to data sensitivity. One option is a self-hosted Claude apps gateway, which records a per-request audit log carrying the IdP (identity provider) identity, so each entry is tied to a person. Using another LLM gateway is also possible.

There is a trade-off to check first: Claude Code sessions that go through a gateway aren't eligible for the HIPAA configuration, which serves Claude for Enterprise organizations with HIPAA enabled. If that doesn't describe Mei's company, the Claude apps gateway gives her the log she wants.